**Code review: a version report and archive helper for Claude Managed Agents (Go SDK, beta namespace)**

The submitted code is meant to print the history of a Managed Agents agent (the stored model, system prompt and tools) and then archive it.

```go
iter := client.Beta.Agents.Versions.ListAutoPaging(ctx, agent.ID, anthropic.BetaAgentVersionListParams{})
for iter.Next() {
    version := iter.Current()
    fmt.Printf("Version %d\n", version.Version)
}
client.Beta.Agents.Archive(ctx, agent.ID, anthropic.BetaAgentArchiveParams{})
```

**Comment 1: the iterator's error is never read.** The listing call and the `Next`/`Current` loop are right, but the pattern has a third part. Call `iter.Err()` after the loop and handle what it returns, so that a failed listing is not treated as a finished one.

**Comment 2: the report omits dates.** Every item from `ListAutoPaging` has an `UpdatedAt` timestamp as well as its `Version` number. Print it with `version.UpdatedAt.Format(time.RFC3339)`.

**Comment 3: the archive result is dropped.** `client.Beta.Agents.Archive` is the correct method, with the agent ID and an empty `anthropic.BetaAgentArchiveParams{}`. It returns an error as its second value, and that error needs a check.

Suggested revision:

```go
iter := client.Beta.Agents.Versions.ListAutoPaging(ctx, agent.ID, anthropic.BetaAgentVersionListParams{})
for iter.Next() {
    version := iter.Current()
    fmt.Printf("Version %d: %s\n", version.Version, version.UpdatedAt.Format(time.RFC3339))
}
if err := iter.Err(); err != nil {
    panic(err)
}

_, err = client.Beta.Agents.Archive(ctx, agent.ID, anthropic.BetaAgentArchiveParams{})
if err != nil {
    panic(err)
}
```

With this ordering, the archive call runs only when the full version list was read without an error.